**"Is this a bug?" Questions about Claude Code 2.1.287**

Some behavior in Claude Code looks different after version 2.1.287 because it was changed on purpose.

**I sent a slash command from `claude agents` and nothing happened yet. Why?**
If a turn was running, the command is waiting. Version 2.1.287 made slash commands other than `/stop` run when the current turn ends. Replies from `claude agents` were also changed to arrive as queued messages.

**The model switched automatically after a flagged message, but my effort level stayed the same. Is that expected?**
Yes. As of 2.1.287, an automatic model switch after a flagged message keeps your current effort level and does not adopt the new model's default.

**A shell write stopped and showed me where it would land. What triggered that?**
One trigger is a symlink committed to the repository that leads onto a sensitive file or out of the working tree. For such a write, 2.1.287 names where it lands and waits for a person, and it does so on lines with a `~` target too.

**Screen reader mode no longer pauses before each line. Can I get the pause back?**
You can. The release changed screen reader mode to write new or changed lines without first pausing with the cursor at the start of the line. Setting `CLAUDE_AX_PREPARK_MS=50` restores the pause.